A developer who wants Claude to judge for itself when to think, and for how long, should pick adaptive thinking. That dynamic choice of timing and amount is what the mode provides, and it is the recommended setting on the Claude API for models from the 4.6 generation onward: Sonnet 4.6+, Opus 4.6+, and Fable / Mythos 5/5.1/5.2. Java SDK code requests it by passing a `ThinkingConfigAdaptive` to `.thinking(...)`.